# "Is this safe?" Questions and answers about Claude Code

**Where does my code go?**
Claude Code runs on your own machine and communicates directly with Anthropic's API. No third-party servers sit in between.

**Will my code be used for training?**
Under the Enterprise plan, Anthropic does not train its models on your code or your prompts.

**Can Claude Code act without my approval?**
The design is permission-first: your approval gates file edits, shell commands and external calls. File reads inside your working directory don't prompt. OS-level sandboxing for shell commands is available as an option.

**How do I change how often it asks?**
Press Shift+Tab to cycle the permission modes. The three used most are these:

- In **default**, Claude asks before risky edits or commands.
- In **acceptEdits**, file edits and common filesystem commands such as mkdir, mv and cp go through without asking, and Claude still checks before other shell commands.
- In **plan**, Claude proposes and you approve before anything changes.

**What if it is heading the wrong way?**
Ctrl+C halts Claude in the middle of a task. Pressing Esc twice brings up the rewind menu, where you pick an earlier point in the conversation and roll back to it, along with the file changes Claude made since then.

**Should I still check Claude's changes myself?**
Yes. Claude can be wrong while sounding confident. Read the diff before you commit, and verify any change that touches a critical path. The recommended attitude is to treat Claude Code as a sharp junior developer whose work you check, and not as an oracle.